**I've written a few plugins, so I assume Brand Voice just writes its guidelines file relative to whatever directory the agent is running in. Correct?**

No. The guideline-generation skill in Tribe AI's Brand Voice plugin tells Claude to resolve the save path against the user's working folder, not the current working directory. It also tells Claude to confirm the working folder path before writing anything. The skill's stated reason is that the agent's working directory may differ from the user's project root, especially in Cowork, where plugins run from a plugin cache directory. The file has to be saved as `.claude/brand-voice-guidelines.md` inside the user's working folder.